**Q: I keep seeing both `mail:read` and `mail:read:admin` in Zoom's scope list, and I can't tell which one my integration should request. What separates them?**

They differ in whose mail they reach. Among Zoom's classic OAuth scopes in the Mail category, `mail:read` reads the content of the user's own mailbox. `mail:read:admin` is broader: the Zoom plugin's classic scopes reference (anthropics/knowledge-work-plugins repository) describes it as "Read all mailboxes' content under the account, and account level settings."

An integration that shows a user their own emails matches the description of `mail:read`. One that reads across every mailbox under the account, or reads account-level settings, matches `mail:read:admin`. The APIs listed under the two scopes are the same.